**The `tool_use` block that ends a memory reply**

`tool_use` is the content block in which Claude 4 and later models ask for a memory tool operation. It is a request, and nothing has been read or written yet when it arrives:

```json
{
  "type": "tool_use",
  "id": "toolu_01C4D5E6F7G8H9I0J1K2L3M4",
  "name": "memory",
  "input": {"command": "view", "path": "/memories"}
}
```

Your application carries out the operation, places the outcome in a `tool_result` block, and sends the conversation back to the Claude API so that Claude can go on. This is the same standard tool-use loop that other client-run tools follow.